A comic shop emails subscribers a weekly recommendation written by Claude. The C# developer filters the reply's pieces by type with LINQ, expecting text objects, and has trouble getting at them because the pieces are not the type he assumed.

In the Anthropic C# SDK, each item of `response.Content` is a `ContentBlock`, a union wrapper that holds one of several block variants. The concrete object sits inside it. Reading `.Value` unwraps the variant, and only then does `OfType<T>` select the wanted kind:

```csharp
foreach (var text in response.Content.Select(b => b.Value).OfType<TextBlock>())
{
    Console.WriteLine(text.Text);
}
```

Changing the last step to `.OfType<ThinkingBlock>()` collects Claude's thinking instead of its text. The query needs `System.Linq`, which `ImplicitUsings` covers in a project made with `dotnet new console`. The `TryPick*` methods, such as `TryPickText`, are the alternative way to narrow a block.